**Q: My `Notification` hook fires on unanswered permission requests when I use Claude Code in the VS Code extension and Claude Desktop. Can I switch that off there without losing it in the terminal?**

Yes. Set the environment variable `CLAUDE_CODE_DISABLE_PERMISSION_PROMPT_NOTIFY_HOOKS` to `1`, on Claude Code v2.1.233 or later. Claude Code then skips your `Notification` hooks for unanswered permission requests in sessions where it passes those requests to the Agent SDK's `canUseTool` callback. Claude Desktop and the VS Code extension both host Claude Code that way. Terminal sessions are unaffected by the variable.

In `~/.claude/settings.json`:

```json
{
  "env": {
    "CLAUDE_CODE_DISABLE_PERMISSION_PROMPT_NOTIFY_HOOKS": "1"
  }
}
```